**Top-level fields in a Get Environment response**

Get Environment, the Claude API's beta endpoint `GET /v1/environments/{environment_id}`, has a sample 200 response with ten top-level fields: `id`, `archived_at`, `config`, `created_at`, `description`, `metadata`, `name`, `type`, `updated_at` and `scope`. The `id` begins with `env_`. The sample is shown here without its nested `config` object:

```json
{
  "id": "env_011CZkZ9X2dpNyB7HsEFoRfW",
  "archived_at": null,
  "created_at": "2026-03-15T10:00:00Z",
  "description": "Python environment with data-analysis packages.",
  "metadata": {},
  "name": "python-data-analysis",
  "type": "environment",
  "updated_at": "2026-03-15T10:00:00Z",
  "scope": "organization"
}
```